The Video SDK runbook in the partner-built Zoom plugin of Anthropic's `knowledge-work-plugins` repository supplies two copy/paste validation commands for a Zoom Video SDK app. The first verifies that the signature/token endpoint responds, and the second verifies that the app page is reachable.

```bash
# 1) Verify signature/token endpoint responds
curl -sS -i "$VIDEO_SDK_BASE_URL/api/signature"

# 2) Verify app page is reachable
curl -sS -i "$VIDEO_SDK_BASE_URL"
```

The runbook expects JSON from the token endpoint and HTML from the app route.